Which workspace a Claude request goes to determines whether Enterprise Frontier Safeguards (EFS) covers it, since all requests in a workspace with the feature turned on fall under it. A company offering EFS to its customers (beta) can also have that workspace's data encrypted with a key of its own or the customer's. This optional key is called a customer-managed key.